Samir wants the main Claude Code conversation to be reminded to double-check a helper agent's findings once the helper reports back. He attached the reminder to the event for a helper finishing. The helper then kept working on the reminder itself, which wasn't what he intended.

He used a `SubagentStop` hook. When that hook returns `decision: "block"` with a `reason`, or `hookSpecificOutput.additionalContext`, the subagent keeps running and the text goes to the subagent. To add context to the parent session after a foreground subagent returns, Claude Code calls for a `PostToolUse` hook on the `Agent` tool, the tool Claude uses to spawn subagents:

```json
{
  "hooks": {
    "PostToolUse": [
      {
        "matcher": "Agent",
        "hooks": [
          {
            "type": "command",
            "command": "/path/to/remind-parent.sh"
          }
        ]
      }
    ]
  }
}
```

Samir moves the reminder into `remind-parent.sh` and keeps `SubagentStop` for instructions meant for the subagent.